**Q: So with Anthropic's customer-support plugin, anything about billing just goes to the finance team?**

Not everything. The routing rules in the plugin's ticket-triage skill split billing by type. Ordinary billing inquiries go to Tier 1, the frontline support queue. Billing/Finance gets refund requests, contract disputes and complex billing adjustments.

Security is the other specialist queue worth knowing in these rules. The skill routes data access concerns, vulnerability reports and compliance questions to Security. In each case the skill has Claude recommend the team or queue based on the ticket's category and complexity.